For `workflows.max_open_runs`, the default and the maximum are the same number, `10`. The setting, available as the environment variable `CMA_WORKFLOWS__MAX_OPEN_RUNS`, is the most dynamic workflow runs that one session can have open on a self-hosted Claude Managed Agents server. An operator can therefore only reduce it, to as little as `1`. When a session is at whichever value is in effect, the server refuses to start another run for it.